An identifier that begins with `capp_`, such as `capp_011CZkZjLP1cWxj5EtMmdgbq`, names a Claude Tag Bundle. One that begins with `apr_`, such as `apr_01SvpyRQK3nN6eH9uhRA7n1q`, names a Bundle Domain, which is a network rule of a Bundle. When calling the Claude API's beta Get Bundle Domain endpoint, the `capp_` string goes in the `bundle_id` path parameter and the `apr_` string goes in the `domain_id` path parameter.